One settings file has to feed two programs at a bakery franchise: a PHP ordering site and a TypeScript kiosk back end, both of which have Claude describe seasonal cakes through the company's AWS account. The developer is about to write a table that translates setting names between the languages.

No translation is needed, because the beta TypeScript and PHP clients for Claude Platform on AWS share the same camelCase options: `apiKey`, `awsAccessKey`, `awsSecretAccessKey`, `awsProfile` and `awsRegion`. What differs is the client name and the install command. TypeScript's client is `AnthropicAws`:

```bash
npm install @anthropic-ai/aws-sdk
```

PHP's client is `Anthropic\Aws\Client`, and its install command names two packages:

```bash
composer require anthropic-ai/sdk aws/aws-sdk-php
```

With keys spelled this way in the settings file, both programs can pass the values along under the same names.